Server-side fallback, the Claude Platform beta feature that retries a refused request on another model within one API call, supports ten models. They are `claude-fable-5-2`, `claude-mythos-5-2`, `claude-fable-5-1`, `claude-mythos-5-1`, `claude-fable-5`, `claude-opus-5-6`, `claude-opus-5-5`, `claude-opus-5`, `claude-sonnet-5-6` and `claude-sonnet-5-5`. The feature uses the beta header `server-side-fallback-2026-07-01` and is offered on the Claude API and on Claude Models on Google Cloud (Anthropic managed).